**No GitHub option in Claude's + menu**

If you open the **+** menu in a Claude chat and find nothing for adding a repository, check whether your GitHub account is connected to Claude. The connection is made on the GitHub integration's page, https://claude.ai/customize/connectors/integration-github, which shows either **Connect** or **Add** for GitHub; select the one you see. Team and Enterprise members also need GitHub turned on for their organization first. Once the account is connected, reopen the menu and look for **Add from GitHub**.